Diego's translation agency is moving its batch job from a trial workspace to a production one. The job runs under its own account, and Diego has to attach the new workspace to that account, check the result and drop the old one.

The account is a service account, and the Claude API's beta Organization endpoints give it three workspace calls:

```
POST   /v1/organizations/service_accounts/{service_account_id}/workspaces
GET    /v1/organizations/service_accounts/{service_account_id}/workspaces
DELETE /v1/organizations/service_accounts/{service_account_id}/workspaces/{workspace_id}
```

`POST` adds a workspace to the service account. `GET` on that same path lists its workspaces, which lets Diego confirm the addition. `DELETE`, with the trial workspace's ID at the end of the path, removes it.

None of the three takes an Admin API key. Diego first gets an OAuth access token with the `org:admin` scope by running `ant auth login --scope org:admin`; a workload identity federation rule is the other route to that token.